The list on **Select an organization** can contain organizations that aren't linkable. This screen belongs to the approval page for Linked billing, the beta Claude API feature where a customer's Claude organization pays for an app's usage. A person who belongs to several Claude Platform organizations can be shown the screen even when only one of those organizations can link, and in that case the ones that can't link are listed as well.